Priya leads a penetration-testing firm and wants to bring in a freelance tester who has only ever used his personal Gmail address for work. The firm holds Red Team Access, one of the access levels in Anthropic's Cyber Verification Program (CVP), and the quickest route seems to be inviting that address as it is.

The CVP security requirements rule this out. At the Red Team Access level, Approved Users (the people approved to use the grant) must sign in with accounts on the customer's domain. Personal accounts and webmail accounts are not permitted. Before the tester can work in the Granted Workspace, which is the workspace the grant covers, Priya's firm has to give him an account on its own domain, and he has to use that account to sign in.